HIPAA status in Claude Managed Agents is set for the product as a whole: "Not eligible" applies to all Managed Agents sub-features. Async tools, the beta capability that lets an agent respond to messages while its tool calls run, share that status. As a result, a workload that requires HIPAA eligibility can't rely on async tools, on any of the models or platforms that offer them.